`allowManagedPermissionRulesOnly` is a Claude Code setting with a side effect on plugins. A plugin's skills and commands can pre-approve tools in their `allowed-tools` frontmatter field. With this setting turned on, developers can get permission prompts for those tools anyway. An administrator can exempt the field for plugins from the organization's own marketplace by declaring that marketplace in the managed `extraKnownMarketplaces` setting, for example:

```json
{
  "extraKnownMarketplaces": {
    "your-marketplace": {
      "source": { "source": "github", "repo": "your-org/your-marketplace" },
      "autoUpdate": true
    }
  }
}
```